Claude Whiteboards is a beta feature of Anthropic's Claude product, categorized in the Claude changelog under Artifacts. It gives a team and Claude a single shared board for brainstorming, so people and Claude contribute in the same space. The image in the November 10, 2026 announcement shows this arrangement: two sticky notes on a shared whiteboard, one written by a person named Theo and one by Claude, with reaction stickers.